**"Held by a policy rule"**

**Held by a policy rule**, or **Held by** followed by a rule's purpose in quotes, is a **Claude Approvals** check title meaning that a rule holds the GitHub pull request. The check's summary shows the rule. Ask whoever maintains the policy file what that rule needs, then push a fix. The maintainer can be found by seeing who last changed `.claude/approvals.yml` on the default branch.